**Writing a runbook for our SPIFFE-to-Claude login. How does on-call tell a good exchange from a bad one, and where do they look next?**

A successful exchange of a JWT-SVID (SPIFFE's signed JWT) at Anthropic's token-exchange endpoint returns an `access_token` that starts with `sk-ant-oat01-`.

A denied exchange can come back as a `401` `authentication_error` with the message `Authentication failed`. That response is opaque, so send on-call to the Claude Console's authentication history page at `platform.claude.com/keys/workload-identity?tab=history`, which shows the deny reason. For SPIRE deployments, add one likely suspect to the runbook: the most common SPIRE-side cause is SPIRE Server's `jwt_issuer` not matching the URL registered as the federation issuer.